Of three context-management strategies in the Claude API, two involve prompt wording and one is configured purely with numbers and a list. Compaction (summarizing the window) and the memory tool (persistent note files) have a prompt to tune. The remaining one is adjusted through the numeric `trigger`, `keep` and `clear_at_least` values plus the list-based `exclude_tools`, and offers no prompt at all. That strategy is tool-result clearing, set up as the edit type `clear_tool_uses_20250919` under the beta `context-management-2025-06-27`.